**Filling the vector store with vectors and their text**

Once every chunk of a report has a numerical vector, or embedding, both need to be saved so that a later search can return readable text. Claude Academy's "Claude with Amazon Bedrock" course does this as the third step of its Retrieval-Augmented Generation (RAG) flow. The Python loop walks the two lists in parallel and attaches each chunk as metadata in the form `{"content": chunk}`, using the `add_vector` method of the course's custom `VectorIndex` class:

```python
store = VectorIndex()

for embedding, chunk in zip(embeddings, chunks):
    store.add_vector(embedding, {"content": chunk})
```